May 3 to May 10 makes 7 payable rental days in the desk_agent eval's invented Acme Insurance manual, part of anthropics/claude-cookbooks. The count opens on rental pickup or delivery to the shop, whichever is later, and closes on rental return or on repair completion or settlement, whichever is earlier. Each calendar day is priced at the lower of the billed rate and the daily limit, with the aggregate limit capping the result. None of this is paid without a rental endorsement on the policy. The calculation is step 9.7, "Towing and rental".